Crypto is one of the areas covered by the tools of the Webull plugin, whose Claude marketplace tagline is "Your Global Multi-Asset Trading & Analysis Powerhouse". Three tools in its list begin with the prefix `get_crypto_` and are named for bars, instruments and a snapshot. Written in full, these Webull tools for Claude are `get_crypto_bars`, `get_crypto_instruments` and `get_crypto_snapshot`.